After a reorganization, a game studio's art team moves to a new Slack channel. Their build engineer, Tomoko, figures she can edit one ID in Terraform and point Claude at the new place.

That edit does more than she expects. In the Anthropic Terraform provider (public beta), the `anthropic_beta_claude_tag_slack_channel` resource identifies its channel through the `slack` argument:

```terraform
slack = {
  channel_id   = "C0456EFGH"
  workspace_id = "T0123ABCD"
}
```

The IDs above are samples. This argument cannot be updated in place, so changing it destroys the resource and creates it again. Destroying removes the old channel from Claude Tag with its sessions and memory, and Terraform refuses the replacement until `deletion_protection = false` has been applied, along with `enabled = false` if Claude is on there.

Tomoko also has to check who owns the destination, because the organization must own the Slack workspace that `slack` names.